Reaching Azure AI Foundry from the Claude Office add-in can be done with or without an API key. Without one, each user signs in through Entra, the organization supplies a Foundry resource and its own Entra app, and the manifest holds `azure_resource_name`, `entra_sso=1`, `graph_client_id`, `entra_scope=https://cognitiveservices.azure.com/.default` and `gateway_auth_source=entra`. With a key, the manifest needs `azure_resource_name` and `azure_api_key`, backed by a Foundry resource and its API key. The `/claude-for-msft-365-install:setup` wizard labels the key-based route `foundry` and the sign-in route `foundry` (keyless).